**"Pattern identifiers" and "match indicators": are these snippets of our prompts, and do they go dark when we revoke our key?**

No on both counts. They are examples of safety screening metadata, which consists of records derived from Anthropic's automated safety scans. That metadata is not conversation content, so these items aren't excerpts of what your users and Claude said.

They also stay readable after revocation. When you use customer-managed encryption keys (CMEK), safety screening metadata is retained under Anthropic-managed encryption instead of under your key. Revoking your key therefore doesn't cut off access to it, and it can still be read afterward.